**Q: After I unpause my weekday-morning report job, can I see when it's next going to run without working out the cron myself?**

Look in the `schedule` field. The beta Unpause Deployment endpoint of the Claude API returns the Managed Agents deployment, and Anthropic's sample for a weekday morning report shows:

```json
"schedule": {
  "expression": "0 9 * * 1-5",
  "timezone": "America/Los_Angeles",
  "type": "cron",
  "last_run_at": "2026-03-16T16:00:09Z",
  "upcoming_runs_at": [
    "2026-03-17T16:00:00Z",
    "2026-03-18T16:00:00Z"
  ]
}
```

The `type` is `cron`, `expression` holds the cron pattern and `timezone` names the zone. Future run times appear as timestamps in the `upcoming_runs_at` array, and `last_run_at` records the most recent run. A schedule is an optional part of a deployment.